`@name` and `--connection <name>` (shorthand `--conn`) tell an `mcpdo` command which open connection to use. `mcpdo` is the experimental connect-once Model Context Protocol (MCP) client. These two commands address the same connection:

```bash
mcpdo @my-server tools/list
mcpdo --conn my-server tools/list
```

The `@name` form takes only letters, digits, `_`, `.` and `-`. For that reason, a connection named after a URL can only be addressed with `--conn <url>`.